# Two teams, one destination: Claude Sonnet 5.6

Team North runs a summarizer on Claude Sonnet 5.5. Team South runs a similar one on Claude Sonnet 4.6 and has a Priority Tier commitment. Both use the Messages API on the Claude API, and neither sets an effort level. Their preparation overlaps in some places and splits in others.

**Where they match**

Both starting models default to `high` effort, and Claude Sonnet 5.6 defaults to `medium`. North decides to set `high` explicitly so that the level doesn't move. South prefers to test several levels and pick one. Either approach is valid.

Both teams also need to compare token usage on a few complete requests, since the number of tokens the API adds for the system prompt and tools can change.

**Where they part**

| Topic | North (from Sonnet 5.5) | South (from Sonnet 4.6) |
| --- | --- | --- |
| Tokenizer | Unchanged | About 30 percent more tokens for identical text, varying with content |
| Budget work | Measure whole requests | Measure whole requests, and revise `max_tokens` and cost estimates |
| Capacity concern | A separate ramp limit | No Priority Tier support |

North might assume that an unchanged tokenizer means unchanged usage, but the tokens added around the system prompt and tools can still shift the total. A team coming from Claude Sonnet 5 or Claude Haiku 5.5 is in that same position, because those models share the tokenizer as well.

For throughput, North keeps its existing rate limits: Claude Sonnet 5.6 and Claude Sonnet 5.5 share them on the Claude API, custom limits included. The ramp limit belongs to Claude Sonnet 5.6 alone, so North shifts its heavy traffic in stages. South has to size its Claude Sonnet 5.6 capacity with the commitment left out.